Claude Duet, the Anthropic app where Claude works as a proactive agent, connects with the tools a business runs on through the Claude Marketplace. It can use the over 6,000 connectors and plugins offered there. The tools that Anthropic names for Claude Duet include Gmail, Slack, Intuit QuickBooks, Stripe, Gusto, LinkedIn, Docusign, HubSpot, Canva and Shopify.